Grant reviewers need clear figures, and a plain description of the experimental design is enough to begin finding material for them. A researcher might tell Claude that a proposal on CAR T cell therapy for solid tumors needs one panel on T cells engineered with chimeric antigen receptors and another on cancer cell death mediated by CAR T cells. Relevant template and icon suggestions come back when Claude is linked to the researcher's active account through the BioRender connector.